**Q: Will `/claude-api latency-optimize` brute-force every combination of paid speed-ups and savings to stay at "no extra cost"? Sounds expensive to test.**

It won't. Only the most promising pairings are tried, and only inside the testing budget you approved. Pairings come up at all because the "no extra cost" limit applies to total cost per task, not to each change. A paid lever, such as pre-warming or hedged requests, may therefore be tested when it's paired with savings that could bring the total back to today's cost or lower. A smaller Claude model and fewer output tokens are two examples of such savings. With no approved spend, nothing billed runs, pairings included.